A localization engineer has 200 help-center articles whose translations need review. Her current approach is a hand-written Python loop that calls one agent per article, and she rewrites the coordination code whenever the task changes.

Dynamic workflows, a Claude Code feature, take over that coordination. Claude writes a complete JavaScript orchestration script for the task and passes it to the Workflow tool. The runtime then executes the script in the background, and the script spawns the subagents. From the Python Agent SDK, she allows the tool and asks for a workflow in plain words:

```python
options = ClaudeAgentOptions(
    allowed_tools=["Read", "Write", "Edit", "Glob", "Grep", "Workflow"],
    permission_mode="acceptEdits",
)
prompt = "Use a workflow to review each translated article against its original."
```

The feature needs Claude Code v2.1.154 or later, and `claude-agent-sdk` 0.2.90 and later bundle a compatible CLI. Many subagents use substantially more tokens than one agent would.